**Which identity a Managed Agents agent runs as by default**

Runs of an agent in Claude Managed Agents (beta) execute under a principal, and unless another is specified, that principal is the Anthropic-managed service account, which carries no identifier. A Create Agent request to `POST /v1/agents` ends up with this default whether it leaves the setting out, passes null, or passes `{"type": "service_account"}` explicitly. The setting is the optional `execution_identity` parameter.

```json
{"model": "claude-sonnet-5-6", "name": "Log summarizer", "execution_identity": null}
```